**A role that changed after a different sign-in**

Yuki's consultancy is moving an email domain from Okta to Microsoft Entra. After the move, an analyst signs in through Entra and finds his Claude role lower than it was the week before, though nobody edited his account.

His child organization uses just-in-time (JIT) provisioning. In a Claude parent organization with multiple identity providers (single sign-on applications), JIT provisioning takes a person's role from the mappings of the identity provider they last signed in through. His latest sign-in was through Entra, so the Entra group-to-role mappings now apply.

Yuki, the child organization admin, opens **User provisioning** in admin settings, selects + on the intended role, assigns the analyst's group and chooses Entra as its identity provider. Multiple identity providers are a beta feature for parent organizations enrolled in centralized management, on Enterprise plans and Claude Platform.